**Where may an effort-only system message go?**

*I thought system-role messages in the Claude Messages API could never come first and had to follow a user turn. Does that also hold if mine has no text and only sets the effort level?*

Those strict rules cover system messages that carry content. An effort-only message, one with empty content whose sole job is to set the effort level, renders nothing at its position and gets looser treatment. It may be the first entry in `messages`, and it may follow a turn of any kind. The remaining constraint is ordering: it goes after everything you have already sent. Watch its neighbors as well, because consecutive `system` messages are judged as a group, and the stricter placement rules apply if any of them carries content.